**My harness adds one-turn progress reminders for Claude Fable 5.2. They've done their job by the next request, so can I strip them out of the history?**

No. Keep every reminder in `messages`, with its wording unchanged, on all later requests. This applies to turn-scoped system messages, the beta kind sent with `clear_at: "next_user_message"` and the `mid-conversation-system-clear-at-2026-08-21` header.

Deleting or rewording a reminder counts as editing an earlier turn. Claude Fable 5.2 uses preserved thinking, and an edit to the history invalidates the thinking blocks that come after the changed point. By default, the Messages API rejects a request whose thinking blocks were invalidated this way, while the Message Batches API drops those blocks.